**A $50 USD ceiling on a newly created app**

A teammate tries to link an organization to your unpublished Linked billing app. The approval page refuses them unless they're a listed test user, and once listed, they find that a monthly spend limit is required, can't exceed $50 USD, and **Continue without a limit** isn't offered. Being invoiced by Anthropic for API usage earns no exemption from this. In the Claude Platform OAuth beta, apps from organizations with invoiced billing follow the same test user and cap rules while their status is **Testing**.